**Pushed authorization request: a gate before customer approval (Claude Platform Linked billing, beta)**

A pushed authorization request comes ahead of the redirect that sends a customer's browser to approve your OAuth app. In Linked billing, the beta Claude Platform feature that bills Claude API usage to a customer's own Claude organization, that request acts as a gate. When it succeeds, the redirect can go ahead. When it fails, the redirect should not happen. Write the linking code so that it checks the outcome first and skips the redirect on any failure.